The technical lead of a four-person team has a homegrown agent that needs a rewrite, and she wonders whether to rebuild it or adopt someone else's foundation. StackBlitz faced that choice with Bolt, its natural-language app builder. The company had built its own internal agent to power Bolt and was planning a major overhaul when the Claude Agent SDK arrived. Founding Engineer Dominic Elm recalled: "We were looking at making a ton of improvements to our agent, looking at a v2. But then the Agent SDK came and it just made a lot of sense to go with something that is already used by so many people." According to Anthropic's case study, the decision shifted the focus of StackBlitz's small AI team from building and maintaining agent infrastructure to product innovation.